# FAQ: security posture and usage visibility for Claude

These answers concern partner integrations with the Claude Compliance API, the interface through which security platforms monitor Claude activity. Claude Enterprise plans and Claude Platform customers have access to it.

**Which integration runs SSPM checks on Claude?**
Grip Security does. SSPM stands for SaaS security posture management. Grip pairs those checks with remediation and with visibility into AI agents for Claude.

**Is there an option built on the activity feed that tracks AI adoption?**
Glow ingests the Compliance API activity feed to round out its picture of AI adoption and security posture across an organization's Claude workspace. The aim is consistent governance and security controls for every form of adoption, from individual users through managed deployments to agentic integrations.

**Can a team see autonomous sessions as well as those that people start?**
Island's integration gives security and compliance teams visibility into every Claude session, whether user-driven or autonomous. It reports conversation topics and the usage of tools, models and skills. It also offers continuously enriched detection of sensitive-data exposure and policy violations, which feeds posture assessment and anomaly detection.

**How can a team learn which MCP servers people call?**
Lasso Security centralizes this. It shows who is using Claude, what they are doing, and which MCP (Model Context Protocol) servers and skills they invoke. Every interaction is classified against policies the customer defines, with a full audit trail for compliance.

**Does the Claude Platform provide conversation topics too?**
The Compliance API gives Claude Platform customers activity feed events, such as admin, system and resource events. Prompts and model responses are not available there.